**One API that our agents call expects its key in a custom header. If I put that header in `egress.swap_header_names` on self-hosted Claude Managed Agents, it gets added to the default, doesn't it?**

It doesn't get added. Your list takes the place of the default. `egress.swap_header_names` (`CMA_EGRESS__SWAP_HEADER_NAMES`) names the request headers into which the egress gateway may place a credential's value, and out of the box it is `Authorization`.

If you write a list containing only your custom header, `Authorization` is no longer among the permitted headers. Put both names in the list: `Authorization` and the custom one.

Like the rest of the egress settings on a self-hosted server, this one requires `egress.gateway_enabled: true`. The server doesn't start if it's set without that flag.